**`tool_use_id` versus `custom_tool_use_id` (Claude Managed Agents beta, Ruby SDK)**

`tool_use_id` and `custom_tool_use_id` both reference an earlier session event, but each belongs to a different reply. `tool_use_id` sits in `user.tool_confirmation`, names the tool-use event that paused for approval, and travels with `result`. `custom_tool_use_id` sits in `user.custom_tool_result`, names an `agent.custom_tool_use` event, and travels with `content`.

```ruby
{type: "user.tool_confirmation", tool_use_id: event.id, result: "allow"}

{type: "user.custom_tool_result", custom_tool_use_id: "sevt_abc123",
 content: [{type: "text", text: "All 42 tests passed."}]}
```